Viewers of an online course platform have written in about playback trouble, and a support engineer wants to look at individual playback records as well as broader totals. The platform uses Bitmovin, and he works in Claude.

The Bitmovin connector for Claude includes Observability tools for this, each starting with `observability_`. Three of them deal with impressions:

```
observability_analyzeImpression
observability_fetchImpressions
observability_getImpressionOverview
```

Three more are query tools:

```
observability_query
observability_queryGroupBy
observability_queryTotal
```

The names separate the jobs: analyzing an impression, fetching impressions and getting an impression overview on one side, and a plain query, a grouped query and a total on the other. All six appear in the tool list of the connector's Claude marketplace listing.